**Q: We get big document dumps during workplace investigations. If I feed a batch to `investigation-add` in Anthropic's employment-legal plugin, it keeps a record of everything it looked at and not just the interesting items, correct?**

Correct. The `investigation-add` skill, part of the Employment Counsel plugin in anthropics/claude-for-legal, is described as doing three things with a document batch. It processes the batch against the documented pull criteria, it surfaces the significant items, and it logs everything reviewed.

The stated reason for logging everything is coverage verification: because all reviewed material is recorded, including material that was not surfaced, you can check what the review covered. The surfaced items are the subset brought to your attention. The detailed rules for finding those items and formatting log entries are kept in a separate reference skill named `internal-investigation`.